**Does procurement need to onboard another vendor?**

A lawn-care scheduling app is adding Claude-written appointment reminders, and procurement asks the developer which company will send invoices so that a payee record can be created. The company has also promised Google Cloud a certain level of spending and wants to know whether this purchase sits outside that promise.

With Claude Models on Google Cloud (Anthropic managed), which is the Claude API run by Anthropic and reached through a Google Cloud project, billing runs through Google Cloud Marketplace. The charges land on the company's Google Cloud bill, and no separate invoice comes from Anthropic. If the company holds a Google Cloud spend commitment, the reminder feature's usage counts toward it in the same way that its other Marketplace purchases do. The developer can tell procurement to look for the cost on the Google Cloud bill.